**Q: I run a small support team and none of us are programmers. Surely setting up one of Zendesk's custom agents means months of engineering work?**

No. According to Anthropic's Zendesk case study, it takes about 30 minutes to set up something that used to take months of engineering work. A Zendesk customer writes the agent's instructions in plain English, then connects the agent to Zendesk actions and to outside tools like Jira and Google Drive in a few clicks. These custom agents run on Claude and handle the parts of service work that are specific to a business. The customer also decides which actions each agent is allowed to take.